**The reasoning panel went empty on Claude Opus 5.6**

A coding assistant has a side panel that renders the model's thinking. After the team moves to Claude Opus 5.6 with adaptive thinking, answers arrive but the panel has nothing in it. This is the default on the Claude API for all Claude 4.7 and later models, which send empty thinking text unless told otherwise. To fill the panel again, the request has to set `display` to `"summarized"`.